An embedded-systems engineer has typed two corrections while Claude Code was busy, and both sit waiting in the queue. He has a third half-formed in the input and wants Claude to get all of it immediately.

In Claude Code v2.1.275 or later, `Ctrl+Enter` or `Ctrl+X Ctrl+S` sends queued messages right away, and his current draft goes along with them.

On his first try, `Ctrl+Enter` acted like an ordinary `Enter`. That happens in terminals that don't report extended keys, where the combination arrives as plain `Enter`. `Ctrl+X Ctrl+S` works in any terminal, so he switches to it.

Shell mode, used for `!` commands, is the exception. There the key only queues the command and does not send it at once.